**Decision Guide: Detach or Delete in the Synthflow Connector**

A Synthflow voice agent, which makes and takes phone calls, can have actions and knowledge bases attached to it. The Synthflow connector in the Claude marketplace offers separate tools for attaching, detaching and deleting them. This guide pairs common goals with the tool whose name matches.

**If the goal concerns an action:**

- To make a new one, the tool is `create_action`.
- To give it to an agent, the tool is `attach_action_to_agent`.
- To take it off an agent, the tool is `detach_action_from_agent`.
- To delete the action itself, the tool is `delete_action`.

**If the goal concerns a knowledge base:**

- Starting a new one calls for `create_knowledge_base`.
- Putting in files calls for `add_knowledge_base_files`, and putting in an item calls for `add_knowledge_base_item`.
- Linking it to an agent uses `attach_knowledge_base_to_agent`, and unlinking it uses `detach_knowledge_base_from_agent`.
- Removing items from it uses `delete_knowledge_base_items`.
- Removing the knowledge base itself uses `delete_knowledge_base`.

A knowledge base therefore offers three different removal choices: detaching it from an agent, deleting its items, or deleting the knowledge base. An action offers two, detaching and deleting.

The choice has consequences because the connector does more than read. It reads the user's Synthflow workspace data and is able to make changes on the user's behalf. The marketplace listing says that destructive actions, with deletions given as its example, are clearly marked and confirmed. Three tools in this guide are deletions: `delete_action`, `delete_knowledge_base_items` and `delete_knowledge_base`.